**A cleanup step that makes a retry look different**

Some applications tidy a conversation before resending it. On Claude Platform, that tidying can be the reason a retry after a refusal is reported as not matching the refused request, despite the two appearing identical at a glance. The thing to inspect is whether the code dropped thinking blocks. Fallback credit, the beta enabled by `fallback-credit-2026-07-01`, checks a token-bearing retry against the original request, and stripped thinking blocks are a known cause of a failed check.